Personal Finance in Claude can answer "Where did my money go this month?" by adding up spending across the accounts a user connected and sorting it by category. Follow-up questions go further: Claude can check previous months for comparison, identify payments due before payday, and say what will be left. In Anthropic's example, the month's spending came to $4,309.37, and $1,393.22 would remain after four upcoming payments.